**Cron scheduling with scheduled deployments**

A scheduled deployment runs a Claude Managed Agents agent on a recurring cron schedule, meaning a repeating, time-based timetable. The agent it runs is the usual Managed Agents definition: a model, a system prompt, tools, MCP servers, and skills. Reach for this feature when the same job has to come around again at regular intervals. Claude Managed Agents is in beta, under the beta header `managed-agents-2026-04-01`.